"Agents and workflows" is the last topic module before the final assessment in the Claude Academy course "Claude with Google Cloud's Vertex AI." It has a lesson for each of three workflow types: parallelization, chaining and routing. The module then covers agents and tools, environment inspection, and a comparison lesson titled "Workflows vs agents," followed by a quiz.